After adding a second data source to a bike-shop repair tracker, a parts catalog behind a login, the developer starts a job. It launches normally, then the catalog refuses the agent's connection. The mechanic's stored logins were passed in as usual, so the failure looks puzzling.

The cause lies in how Claude Managed Agents (beta) pairs vault credentials with MCP servers. Each MCP credential in a vault is keyed by an `mcp_server_url`, and its token is injected when the agent connects to a server at that URL. When nothing in the session's vaults matches, the platform still attempts the connection, only unauthenticated. That attempt errors if the server requires authentication.

Here the mechanic's vault has no credential for the catalog. Adding one whose `mcp_server_url` is the catalog server's URL lets the token be injected. If an existing credential holds the wrong URL, archive it and create a new one, since that field is locked.